Jonas administers Claude for a manufacturing company and has already registered his own app credentials with an analytics vendor. He wants the vendor's remote MCP server to be reached using those credentials instead of the shared ones other customers use.

What he wants is a customer-supplied OAuth client, which is possible in two cases:

* The vendor's listing asks for credentials entered at connection time. Each customer then supplies its own OAuth client.
* An administrator adds the server by URL as a custom connector and enters an OAuth client there.

If the listing doesn't ask for credentials, enterprise customers using it connect through the same OAuth application as everyone else, so Jonas takes the second route. He adds the server as a custom connector and enters his client ID in the dialog. The client secret is optional, needed only if the vendor's authorization server requires confidential-client authentication.